**What resending a conversation uncached costs**

Sending the full dialogue without caching on each turn cost $0.223 USD per task when Claude Sonnet 5, at its default effort, worked through 114 retail agent tasks. That is the stock behavior of the public tau2-bench harness. The same workload came to $0.062 USD per task after a single kind of change, a 72% saving measured on September 8, 2026. The change was prompt caching on the Claude API, with a breakpoint placed on the system prompt and a second on the newest message, and nothing else in the harness toggled.